Five states describe the coding agent in riv2025-long-horizon-coding-agent-demo, the archived repository that Anthropic built for AWS re:Invent 2025. Their names are `continuous`, `run_once`, `run_cleanup`, `pause` and `terminated`. Moving from one to another is the job of `read_agent_state()` and `write_agent_state()`, a pair of functions found in `claude_code.py`. The file used to manage this state machine is called `agent_state.json`.